**Q: After I choose a document with "@" in the CLI from the Claude Academy MCP course, I figured the model just receives the name and then calls a tool to open it. Correct?**

Not quite. In the CLI application of the Claude Academy course "Introduction to Model Context Protocol", selecting a resource with "@" causes the application to include the resource content directly in your prompt. It then sends everything to the AI model without requiring additional tool calls.

So the model receives the document's content together with your question. This is what resources in the Model Context Protocol (MCP) are for: the server exposes information, the client code reads it with a ReadResourceRequest, and the returned content goes into the prompt.